`zoom_video_sdk_api.h`, `zoom_video_sdk_interface.h` and `zoom_video_sdk_delegate_interface.h` are the three headers included by the C++ quick start in the `video-sdk/linux` skill, which is part of the partner-built Zoom plugin for Claude. After the includes, the quick start uses the `USING_ZOOM_VIDEO_SDK_NAMESPACE` macro, and only then creates the Zoom Video SDK object.

```cpp
#include "zoom_video_sdk_api.h"
#include "zoom_video_sdk_interface.h"
#include "zoom_video_sdk_delegate_interface.h"

USING_ZOOM_VIDEO_SDK_NAMESPACE
```